After a routine credential swap, the developer of a homework-help app notices that the new admin secret reaches endpoints that refused the old one. Nobody ticked any permission boxes, and both secrets begin with `sk-ant-admin01-`.

That prefix marks a Console Admin API key, created in the Claude Console. Such a key has no selectable scopes. It receives its Compliance API scopes at creation and never gains more, so what it can reach depends on when it was made. A key created while the Compliance API is on for the organization reaches the Activity Feed with `read:compliance_activities`. A key created while the Safety Cases API is available to the organization also gets the scopes for Safety Cases.

If the Safety Cases API became available between the two creation dates, the replacement carries those scopes and the older key does not.